A contracts manager at a marine-insurance broker sends a developer a one-line question about the safeguards program that their claims-drafting vendor asked them to apply for: is it a finished product, and which paperwork governs it?

The program is Anthropic's Enterprise Frontier Safeguards (EFS), and it is in beta. It is available under the customer's agreement with Anthropic, which can include terms such as these:

- the Internal use only terms
- the Commercial Terms of Service (https://www.anthropic.com/legal/commercial-terms)
- the Service Specific Terms (https://www.anthropic.com/legal/service-specific-terms)

These are examples, so the broker's own agreement with Anthropic is the document to read. The developer's reply can state the beta status, name those three sets of terms, and note that the governing agreement is with Anthropic even though the requests travel through the vendor's product.